"How long before we have something live?" a chief technology officer asks her project lead, who is planning the company's first AI support feature and has no history to estimate from. He finds a reference point in Anthropic's case study on StubHub, the ticket marketplace. StubHub launched its first Claude use case within six weeks. The work didn't stop at launch. Timothy Addison, StubHub's Engineering Org Chief of Staff, said: "It evolved into a continuous improvement loop—constantly refining, expanding, and optimizing the experience." He also credited the vendor's help: "The Anthropic team's support, expertise, and responsiveness helped us move quickly and confidently." The project lead can report six weeks as StubHub's time to a first use case, and add that refinement continued afterward.